**Q: While reading agents through Anthropic's Terraform provider, I noticed that one agent's web fetch settings have a null where the URL sources should be. How should I interpret that?**

A null there means the setting was not set, and that allows every source. The attribute is `url_sources`, part of the `web_fetch` tool config in the `anthropic_beta_agents` data source of the Anthropic Terraform provider (`anthropics/anthropic`, in public beta):

```
items.tools.agent_toolset_20260401.configs.web_fetch.url_sources
```

It states which sources contribute URLs that the `web_fetch` tool may fetch. When it has a value, the data source always returns it in the object form, with the nested attributes `client_tool_results`, `server_tool_results` and `user_input`. Because `url_sources` is read-only, this data source reports the agent's setting and can't change it.